`claude plugin validate` treats unknown fields in a Claude Code plugin marketplace as warnings. This applies in two places within `marketplace.json`, the file in `.claude-plugin/` that lists the marketplace's plugins: the top level of the file, and each plugin entry, meaning each object in the `plugins` array. To see these warnings for a marketplace directory named `my-marketplace`, run this in your shell:

```bash
claude plugin validate ./my-marketplace
```